**Five mistaken beliefs about Agent Skills**

Agent Skills are packages of instructions, metadata, and optional resources that extend Claude. Each belief below is wrong.

**"To get a spreadsheet or a slide deck, I must write a Skill."** Anthropic already offers four pre-built Skills for immediate use. `xlsx` creates spreadsheets, analyzes data, and generates reports with charts. `pptx` creates presentations, edits slides, and analyzes their content. `docx` creates, edits, and formats Word documents, and `pdf` produces formatted PDF documents and reports. They work on claude.ai, the Claude API, and some cloud platforms, but not in Claude Code.

**"Those four are the only Skills Anthropic publishes."** Anthropic's repository at https://github.com/anthropics/skills holds open-source Skills too. One of them, the Claude API skill, ships bundled with Claude Code and can be installed from that repository. It gives Claude up-to-date API reference material, SDK documentation, and best practices for eight programming languages.

**"A ZDR arrangement extends to Skills."** Zero data retention (ZDR) arrangements don't cover Agent Skills. A Skill's definition and its execution data are both kept under Anthropic's standard data retention policy.

**"With Skill content scanning on, every upload gets checked."** Scanning is an option that Claude Enterprise organizations can switch on, and it reaches custom Skills uploaded in claude.ai and Claude Cowork. Anything uploaded through the Claude Console or the Skills API goes unscanned.

**"A Skill that was safe when I reviewed it stays safe."** That assumption breaks when the Skill fetches data from external URLs. Whatever comes back could contain malicious instructions, and a dependency that changes over time can compromise a trustworthy Skill whose own files never changed.